**Q: Subagents always start from a blank slate, right? My logs show an Agent call with `subagent_type: "fork"`, and I never defined anything called fork.**

Most subagents in the Claude Agent SDK do start fresh, but a fork is the exception. A fork is a subagent that copies the conversation so far, so it begins with the parent's context already in hand.

You didn't need to define it. From Claude Code v2.1.302, Claude can start forks in your application with nothing configured, by calling the Agent tool with `subagent_type: "fork"`. That is the call in your logs. If you don't want Claude starting forks, an `Agent(fork)` deny rule in your disallowed tools stops them.